`api/main.py` is the storefront host of the ACME Travel example in anthropics/commerce-agents. It includes the itinerary extension and an `InMemoryMemoryStore`, which `MemorySeeder` refills from `data/memory-seed.json` on boot. A second file, `api/merchant.py`, provides the `today` block on `/overview` and the `/occupancy` read.